Ramp, according to its CTO Rahul Sengottuvelu, had tried to build for what comes 3 to 6 months down the line. He described this approach in his Office Hours conversation with Boris Cherny. His reason concerned timing: "sometimes when you're playing catch up and you're building for what's available today, it might already be too late by the time you ship."